**Hi all, I have an MCP server I'd love Claude to use in GitHub Actions. Where does its config go with claude-code-base-action?**

Pass it with the `--mcp-config` flag inside `claude_args`, the Claude Code Base Action input that forwards extra arguments directly to the Claude CLI. There are two ways to do it. You can point to a JSON file:

```yaml
    claude_args: |
      --mcp-config "path/to/mcp-config.json"
      --allowedTools "Bash(git:*),Read,Glob,Grep"
```

Or you can write the configuration inline as a JSON string wrapped in single quotes:

```yaml
    claude_args: >-
      --mcp-config '{"mcpServers":{"server-name":{"command":"node","args":["./server.js"],"env":{"API_KEY":"your-api-key"}}}}'
      --allowedTools "Bash(git:*),Read,Glob,Grep"
```

Either snippet belongs under `with:` in a step that uses `anthropics/claude-code-base-action@beta`, alongside your prompt and credentials. Both forms use the same `mcpServers` structure.